**PR Steward prerequisites in the Claude organization**

PR Steward, the Claude feature that pushes fixes to GitHub pull requests, has prerequisites in the Claude organization, which is managed at claude.ai. The organization must qualify for PR Steward. It needs usage credits, because those pay for PR Steward's work. It also needs the GitHub connector turned on at **Organization settings > Connectors**, which allows people in the organization to connect their GitHub accounts to Claude.